Sam, a data scientist, wrote a Claude Code plugin that needs a Python virtual environment. He creates it in a folder he invented under his home directory, and now he wants a proper location that works for teammates and outlasts each new plugin version.

Claude Code gives every plugin such a place through the variable `${CLAUDE_PLUGIN_DATA}`. The directory survives plugin updates and is intended for `node_modules`, virtual environments and caches. It resolves to:

```
~/.claude/plugins/data/<id>/
```

Here `<id>` is derived from the plugin's identifier. Sam doesn't have to create the directory himself, because it is created when first referenced. He points his setup hook at a subfolder such as `${CLAUDE_PLUGIN_DATA}/venv`. The install directory, `${CLAUDE_PLUGIN_ROOT}`, would be the wrong choice, since its path changes with each update.